**Q: I'd like to watch how well prompt caching is doing while I work in Claude Code. Is any of that exposed to a status line script?**

Yes, from Claude Code v2.1.251 onward. The JSON sent to your status line script on stdin includes a `prompt_cache` object with the session's prompt cache statistics for the main conversation, including the hit ratio, the misses, and whether the cache is warm. A partial example:

```json
{
  "prompt_cache": {
    "warm": true,
    "misses": 2,
    "hit_ratio": 0.91
  }
}
```

The object is absent until the main conversation's first API response. Your script first runs when the session starts, so it should print something sensible when `prompt_cache` isn't there yet.